A notice sent to an individual is not enough once that person has left the company; their files and email archive have to be preserved by IT. To surface this, a departure since the last refresh is raised as a preservation action item and logged as its own entry in the matter's `history.md`, marked as requiring action. The check is part of the `--refresh` mode of the legal-hold skill, which ships in the litigation-legal plugin of Anthropic's claude-for-legal repository.